# Troubleshooting: local transcript retention in Claude Code

Claude Code removes old local transcript data in a retention sweep. Setting `cleanupPeriodDays` in managed settings gives every machine the same retention period, and the `retention_sweep` OpenTelemetry event shows whether machines run the sweep with that value.

**Comparisons in the query behave oddly.** The `period_days` field and the counters arrive as strings. Cast them to numbers before comparing.

**`used_default` is `"true"`, or `period_days` doesn't match the managed value.** Either sign means the machine isn't applying the managed `cleanupPeriodDays`.

**`result` is `"skipped"`.** Claude Code paused the sweep. Look at `skip_reason` for the cause.

**`error_count` is above zero.** Errors occurred while the sweep listed or deleted files, and data past the retention period can remain.

**`files_past_cutoff` is above zero.** There are two possible causes: the sweep failed to delete files past the retention period, or it found stale synced skills and plugins folders. Read this counter alongside `error_count`.

**A machine sends no event.** Absence alone isn't a failure. If nobody starts Claude Code, no sweep runs and the data stays until the next launch. A session that stays open sweeps at most once. Nothing is emitted by a sweep that is still unfinished when the session exits, or by one that stops on an unexpected error.

**Old data remains after a clean sweep.** The sweep doesn't cover every path, so some local data stays until you delete it.